**`javascript_exec` called where it isn't available**

`javascript_exec` is a member tool of the Claude API's browser use tool (`browser_toolset_20260801`). Your executor, the code that runs browser calls, may have it disabled or may never have implemented it. A call to it still gets a reply, which is an error result stating that the member is unavailable. Other disabled or unimplemented members are handled the same way.

```json
{
  "type": "tool_result",
  "tool_use_id": "toolu_013h2Q55HcNwVyapSpy2s5ZG",
  "toolset_name": "browser",
  "is_error": true,
  "content": "Error: javascript_exec is not enabled in this environment."
}
```